**We spin up preview environments per branch and tear them down nightly. Anything in the Anthropic Terraform provider that's dangerous to destroy on a schedule?**

Two resource types have lasting consequences. Destroying an `anthropic_workspace` archives that workspace for good, and its API keys stop working, so anything still authenticating with one of those keys loses access. Destroying an `anthropic_skill` removes every version of the skill, not just the most recent one.

Read the plan before running `terraform destroy`, and keep shared workspaces and skills out of configurations you tear down routinely. `deletion_protection` is on by default in this beta provider, though some types lack it. For what destroying other types does, check the provider's deletion protection page and the Terraform Registry.